The Data retention page in the Claude Console (https://platform.claude.com/data-controls/retention) is where an organization admin confirms workspace settings before eligible traffic moves to zero data retention (ZDR). If the page has a dropdown menu at the top, the admin selects each workspace there. The workspace for customers who aren't eligible must have standard (30-day) retention, and the one for eligible customers must not. A wrong setting doesn't return an error. This check applies to the Claude API, Claude Platform on AWS, and Claude Models on Google Cloud (Anthropic managed).